**Q: We cover retailers and subscription businesses, and their KPIs have little in common. Does the earnings-analysis skill force one fixed set of operating metrics?**

The list is not fixed. In the report template of the earnings-analysis skill (anthropics/financial-services), the one-page Business Metrics part covers whatever metrics the company emphasizes; customer count, ARPU (average revenue per user), units and store count are the examples given. Those metrics are compared with expectations, and the page discusses trends and outlook. Its Key Operating Metrics table uses generic rows and shows four quarters, year-over-year change, the firm's estimate and the variance:

```
                        Q[X-3]  Q[X-2]  Q[X-1]  Q[X]    YoY Chg  Our Est  Var
[Metric 1]              XXX     XXX     XXX     XXX     +X%      XXX      +X%
```